An instructional coach checks lesson plans to see that the standard is quoted exactly. One plan targets only part b of a standard with lettered pieces, and she wonders what the quote should contain.

After the `k12-lesson-plan-creation` skill (anthropics/k12-teacher-skills) chooses a standard through the Learning Commons Knowledge Graph, it has Claude extract three things: the verbatim statement text, the standard's `code`, and its `caseIdentifierUUID`. The last is an identifier that must be stored, because all subsequent Knowledge Graph calls require it.

For a statement with lettered sub-parts, the verbatim quote is the sub-part or sub-parts that the lesson targets, and the parent standard is named by its code. In the coach's case, the plan should quote part b word for word and refer to the parent by code.